How can a developer tell, from a list of methods in the Anthropic C# SDK, which ones deliver a Claude API response in chunks? Those methods generally correspond to server-sent events (SSE) or JSONL responses, and their return type is `IAsyncEnumerable`. The quickest signal is the name. Each of them, including any that lacks a non-streaming counterpart, carries the suffix `Streaming`.